A busy Claude project can report almost no spend when most of its usage is covered by seats, because seat-covered usage is left out of the count. Totals can also differ from the invoice: the discount is already applied, credits aren't, and recent figures may keep shifting until roughly a week past month end. These caveats apply to the Spend by project report that Claude Enterprise organizations use with project tags, a beta feature.